"No change," says the plan, although a developer of a solar-panel quoting tool just stripped the approval setting out of her Claude Managed Agents definition. The agent still has the old value.

Deleting a key inside a field, or writing `{}`, does not reliably reset it with `ant apply` (Anthropic CLI, `ant` 2.18.0 or later). This applies to keys such as a toolset's `default_config` and the `permission_policy` within it. After a deletion, `ant apply` can report no change and keep the old value. Any other update to that resource can then reset the key to its default without showing it in the plan.

She writes out the full value she wants, which is the rule even when that value is the default:

```yaml
tools:
  - type: agent_toolset_20260401
    default_config: {permission_policy: {type: auto}}
```

`metadata` keys behave differently: deleting one does remove it.